A hotel's front-desk assistant prepends the same staff handbook to each Claude Opus 4.8 request. Its developer plans to cache that text and has penciled in the ordinary input rate for storing it, whichever duration he picks.

Prompt caching prices the write separately, above the $5 / MTok base input price (MTok means million tokens). There are two durations:

| Operation on Claude Opus 4.8 | Price |
| --- | --- |
| Base input | $5 / MTok |
| 5-minute cache write | $6.25 / MTok |
| 1-hour cache write | $10 / MTok |

For a 200,000-token handbook, plain input costs $1.00, a 5-minute write costs $1.25, and a 1-hour write costs $2.00. The hour-long option is double the base rate. The saving comes afterward: cache reads on Claude Opus 4.8 cost $0.50 / MTok. That is 10% of base input for this model, and the percentage differs on some others.